**`permission_policy` placement in a Managed Agents `tools` list: nested or top level?**

It depends on the entry. For the built-in `agent_toolset_20260401` toolset in Claude Managed Agents, nest it under `default_config`. On a custom tool, it is a top-level key next to `name` and `input_schema`. In Python:

```python
# inside the agent_toolset_20260401 entry
"default_config": {"permission_policy": {"type": "auto"}},

# directly inside a "type": "custom" entry
"permission_policy": {"type": "auto"},
```

The policy value is written identically in both places. Under `auto`, a tool call can pause and wait for your approval, so your event loop has to answer it. Answer `deny` when nobody is watching the run, and never answer `allow` to every paused call.